Leila is wiring a Claude chatbot into a library's web page. She has the response object from the Claude API, but the page needs a plain answer string, plus the articles behind that answer to show underneath.

The Claude Cookbook tutorial on retrieval-augmented generation (RAG) with MongoDB, published in March 2024, ends its Python `handle_user_query` function this way, after calling `client.messages.create` with `claude-opus-5-5`:

```python
response_text = "".join(block.text for block in response.content if block.type == "text")
return response_text, search_result
```

`response.content` holds blocks. The expression keeps only those whose `type` is `"text"` and joins their text into one string. The function returns that answer alongside `search_result`, the compiled string of retrieved articles. Leila unpacks both values:

```python
response, source_information = handle_user_query(query, collection)
```

She can then display `response` as the answer and `source_information` below it.